**214,000 tokens written where about 80,000 were expected**

A triage session on Claude Sonnet 5.5 ended 38% more expensive than its 1-hour-cache counterpart in the same run, having written 214,000 tokens to the prompt cache. Comparable sessions in Anthropic's other two runs wrote between 80,000 and 85,000. The cache had lapsed ahead of two turns, because 2 refresh calls out of 39 timed out. Anyone who keeps the 5-minute cache warm with keep-alive requests takes on this timeout risk.